**The toolset entry carries the `cache_control` marker**

A computer use or browser use toolset entry on the Claude API accepts the prompt caching marker directly. Add this field to the toolset entry itself:

```json
"cache_control": { "type": "ephemeral" }
```

The breakpoint then lands after the toolset's definition. A member's `configs` entry does not accept the marker, because the toolset's members load as one definition. Markers are also accepted on member `tool_use` or `tool_result` blocks within a batch action, where they take effect at the end of the batch. Each one counts toward the request's limit of four breakpoints, so use at most one in any turn.